Claude Models on Google Cloud (Anthropic managed) is the Claude API, run by Anthropic and reached through a Google Cloud project. Its support is divided between two providers. Google Cloud Support takes matters involving the Google Cloud account, access, and billing. Anthropic Support takes matters involving Claude itself, a category that includes models, API errors, and rate limits. The subject of a problem determines which of the two to contact.